**Q: Telling an agent to hurry makes me nervous. If I send Claude Opus 5.6 Anthropic's slow-command reminder, does anything in it discourage cutting corners in my repo?**

Yes. The reminder, a system message sent when a command runs longer than 15 seconds, closes with these safeguards:

```text
Don't save time in a way that could overload the computer, damage the user's project, or make the results less reliable. Before deleting something you didn't create, look at what it contains, and ask first if it holds anything the user didn't mention. Still ask for authorization when you normally would, and keep working if the user asked you to.
```

So Claude Opus 5.6 is told to protect the machine, the project, and the reliability of results. It is also told to inspect unfamiliar items before deleting them, to leave its authorization habits unchanged, and to continue when the user requested that.